**Half our team is on Macs and half on Windows. Do we need separate launch instructions for the local tunnel stack?**

One launch line serves everyone. In the MCP tunnels quickstart for Claude Platform (research preview), this command is identical on macOS, Linux and Windows PowerShell:

```bash
docker compose up -d
```

It starts all three services defined in `docker-compose.yaml`: `mcp-proxy` and `cloudflared`, which form the two-container tunnel stack, plus `hello-mcp`, the sample MCP server.

Add one note to your shared instructions. The containers take a few seconds to start, so a log check run immediately can come back empty. Tell people to repeat the check when that happens.